Progressive disclosure is one of the ordering rules in "Communicating clearly," the system prompt text Anthropic offers to make Claude Fable 5.2's final reports easy to follow. The relevant lines read:

```text
Put the key points in the first few sentences. Practice progressive disclosure in your sentence order, and do not use undefined references and ideas in line 1 that won't make sense until the reader reaches line 12.
```

In effect, each sentence should be understandable from what came before it. The same text asks the model to omit unnecessary details unless the reader requests them, without losing the key context.